# File reference: `managed-agents/self-hosted-sandboxes/docker`

A handful of files define the self-hosted Docker sandbox demo in Anthropic's claude-quickstarts repository. Two declare resources for `ant apply`, which shows a plan and creates them on approval. The other three run on the host or build the sandbox image.

| File | Role |
|---|---|
| `agents/sandbox-demo.md` | The agent. Its frontmatter is the configuration and its prose is the system prompt. |
| `environments/self-hosted.yaml` | The self-hosted environment. |
| `start.sh` | Builds the image, then execs `ant beta:worker poll --on-work on-work.sh` with the environment ID from `claude-lock.json` and the environment key from `.env`. |
| `on-work.sh` | Runs once per claimed work item, launches an attached `--rm` per-session container, and returns when it exits. |
| `Dockerfile` | Defines the image in which each session's tools run. |

**The agent's tools.** The agent file pins its toolset:

```yaml
tools: [{type: agent_toolset_20260401}]
```

That is the toolset `ant beta:worker run` serves. The pin matters because a server-default toolset contains tools the worker does not own, and a session stalls on those.

**The image.** The `Dockerfile` starts from `debian:12-slim` and adds the `ant` CLI, pinned by `ARG ANT_VERSION` and fetched for the image's architecture, along with `rg`, `git`, `curl` and `jq`. It sets `ENTRYPOINT ant beta:worker run`. Anything else an agent needs is for the user to add.

**Container flags.** Setting `SANDBOX_DOCKER_RUN_ARGS` passes extra `docker run` flags to the per-session container, for example resource limits and networks.